Fatima is the only operations engineer at her company and is planning two weeks away. She signed in to Sentry once while setting up an automated fixer, and she asks whether someone has to sign in again whenever that access expires.

For the Sentry autofix quickstart in anthropics/claude-quickstarts, ordinary expiry needs no one. Anthropic refreshes the Sentry token. The credential lives in an Anthropic vault and holds two tokens for the Sentry MCP server: an access token and a refresh token.

Before a Managed Agents session connects, Anthropic checks the access token. If it has expired, Anthropic exchanges the refresh token at the token endpoint recorded in the credential. A new sign-in, done with `npm run sentry-login`, is needed only when that refresh fails, for example after someone revokes the grant in Sentry.